**Q: I set `preferredDisplayMode` to `fullscreen` on my MCP App's `ui://` resource. Doesn't that force Claude to open it in the side panel every time?**

No. On the web and in Claude Desktop, `preferredDisplayMode` asks Claude to open a view (one rendered instance of your app's UI) in the side panel without a click, but Claude doesn't always do it. The view stays in the conversation in cases such as these:

- The side panel is showing something else.
- Earlier in the same conversation, the user closed the panel while it showed a view from your connector.
- The side panel can't open.
- The view doesn't support `fullscreen`.

That list isn't exhaustive, so make sure the app also works when it appears in the conversation.